A property-management app has saved the identifier of its maintenance assistant in configuration. The developer tries to assign that plain text value directly when starting a run from Go, and the compiler complains that the field wants a different type.

In the Anthropic Go SDK, the `Agent` field of a Claude Managed Agents session is a union type, `anthropic.BetaSessionNewParamsAgentUnion`, meaning a struct that offers alternative ways to name the agent. The `OfString` variant carries a bare agent ID, wrapped with the `anthropic.String` helper:

```go
session, err := client.Beta.Sessions.New(ctx, anthropic.BetaSessionNewParams{
    Agent: anthropic.BetaSessionNewParamsAgentUnion{
        OfString: anthropic.String(agent.ID),
    },
    // remaining session fields omitted
})
```

In this app, the saved string replaces `agent.ID`. It must identify an agent that already exists, such as one made earlier with `client.Beta.Agents.New`. When a particular agent version is needed, the typed `OfBetaManagedAgentsAgent` variant is used instead (`OfBetaManagedAgentsAgents` in Go SDK 2.16.0 and earlier).